**Q: I just installed Anthropic's Small Business plugin. Why does so much of it seem to start from the email skill?**

The inbox is where most business events first appear. In the Small Business plugin, which lives in the GitHub repository anthropics/knowledge-work-plugins, the inbox-manager skill triages the owner's email. Its handoffs reference points out that a bill, a new lead, a scheduling request and a customer complaint all arrive as email before they exist anywhere else. Because of that, the reference calls inbox-manager "the trigger surface for the rest of the plugin." In practice, it sees an event first and passes it to the skill built for it, such as `ap-processor` for a vendor bill or `speed-to-lead` for a new inquiry.